**Q: As an instructional coach, I want to know what pedagogy sits behind the tiering in Claude for Teachers. Is there a named framework?**

Yes. The `k12-lesson-differentiation` skill, one of the agent skills included with Claude for Teachers, describes its approach as research-based differentiation principles and names two components. The first is the Tomlinson framework. The second is subject-specific access design.

The skill applies these principles when it adapts an existing K-12 lesson for students below, at and above grade-level proficiency. The subject-specific side shows in how the skill is organized: it keeps a separate reference file for each of math, ELA, science and social studies, and those files carry the pedagogy, including eight differentiation rules labeled R1–R8.